Tomás, a consultant studying an open-source agent harness, wants to know which files to read to see how the team made its agent deploy infrastructure before anything else.

In Anthropic's riv2025-long-horizon-coding-agent-demo, an archived repository built for AWS re:Invent 2025, the change is commit `3744400`. It enforced a CDK-first deployment flow, in which the infrastructure code is committed and deployed before the full backend handlers are written. The fix was made in prompts, in three files:

```
prompts/system_prompt.txt
prompts/canopy/system_prompt.txt
claude_code.py
```

The same commit added `--region us-east-1` to all SSM commands, a flag that had been missing before. According to the project's CLAUDE.md, the update was prompted by the runs for issues #17 and #22, where the agent never waited for CI/CD deployment.